**Q: How do I pick the model for a Claude Managed Agents agent on Amazon Bedrock, and can I influence where in the world it runs?**

Both choices go through the `model` field of the beta Create Agent endpoint, `POST /anthropic/v1/agents`. Amazon Bedrock takes an inference profile ID there, such as `us.anthropic.claude-sonnet-5-5`. The prefix of the ID, such as `us.`, `eu.` or `global.`, decides where the model runs.

You can send the ID as a plain string:

```json
"model": "us.anthropic.claude-sonnet-5-5"
```

Or you can send it as `id` inside an object, where it can be 1 to 256 characters long:

```json
"model": {"id": "us.anthropic.claude-sonnet-5-5"}
```

The prefix can't be dropped. An ID without a geography prefix is refused with a 400 error.